**Is dropping the effort level a safe saving on the Claude API?**

*Finance wants lower spend. Can I turn effort down across all our endpoints and move on, or is there a catch?*

The saving is real, and so is the catch. At a lower effort level, Claude thinks less often, and when it does think, it thinks for less time. Thinking tokens are billed as output tokens on the Claude API, so less thinking means a smaller bill.

Hard tasks can lose quality, though, which makes a blanket change risky. Run your own prompts at different effort levels and compare the results, including your most difficult cases. Tracking `usage.output_tokens_details.thinking_tokens` in each run shows how much thinking each level used.